**Every recap in the bulk job came back as an error**

When a live cooking class ends, the platform wants a personal recap for each of 3,000 attendees who chatted with its assistant. The developer submits one bulk job in which each item says "summarize our chat" and points to that attendee's last reply. The results file holds only errors.

The live chats use message threads (Claude API beta, header `message-threads-2026-08-12`), which keep a conversation on the server briefly. The bulk job uses Message Batches, and the two don't combine. A batch request item that includes `thread` ends with an `invalid_request_error`, which shows up in the batch results, so check each item there. Rebuild the items without `thread`, putting the attendee's full conversation and the recap instruction in each one. The conversations must come from the platform's own records, since no API reads a thread.